**Just became our organization's admin. How should I lay out my Anthropic CLI profiles?**

Keep two. Make one a dedicated privileged profile, such as `admin`, that holds the `org:admin` scope for organization administration. Do day-to-day inference on an unprivileged one, such as `default`. The split matters because a profile's scope set rides on every token that the profile mints.

Select a profile per command with the flag or the environment variable:

```sh
ant --profile default models list
ANTHROPIC_PROFILE=default ant models list
```

Watch for one side effect. An `ant auth login` that names a profile also makes that profile the active one, so after a privileged login your unqualified `ant` commands would run as `admin`. Switch back afterwards with `ant profile activate <profile>`, naming an unprivileged profile from `ant profile list`.